A city transport analyst has a sprawling question: how have other towns handled bus route redesigns, and how does that compare with his department's past memos? A quick chat reply will not cover it.

Claude's advanced Research, which Anthropic announced on May 1, 2025, is built for complex requests of this kind. It becomes available when the user toggles on the Research button in Claude. Claude then breaks the request into smaller parts, investigates each part deeply and compiles a comprehensive report. Anthropic said that these investigations can run across hundreds of internal and external sources, drawing on the web, Google Workspace and apps connected through Integrations. The analyst's steps are to toggle Research on, state his full question and wait for the compiled report.